**Code review: a server's `resources/directory/read` handler**

The server under review declares `directoryRead: true` under SEP-2640, the MCP Skills Extension (Final, created 2026-04-23), and serves the `pdf-processing` skill as individual files. For the URI `skill://pdf-processing/templates` it returned this result:

```json
{
  "resultType": "complete",
  "resources": [
    { "uri": "skill://pdf-processing/templates/regional/",
      "name": "regional", "mimeType": "inode/directory" },
    { "uri": "skill://pdf-processing/templates/regional/eu-invoice.md",
      "name": "eu-invoice.md", "mimeType": "text/markdown" }
  ]
}
```

**Remove the trailing slash.** Directory URIs are written without one, so the first item should read `skill://pdf-processing/templates/regional`.

**Stop recursing, and list all direct children.** `eu-invoice.md` sits one level too deep. A client finds it by calling the method again on `regional`. Meanwhile `invoice.md` and `purchase-order.md`, which are direct children of `templates`, are missing and belong here with their ordinary resource metadata.

**Fix the handling of bad URIs.** The handler returns an empty `resources` array when the URI is unknown or names a file. An empty array means an empty directory. For a URI that does not exist, or one that exists but is not a directory resource, the server MUST return error `-32602` (Invalid params), matching what `resources/read` does for unknown resources.

**Cover every directory.** The handler only answers for directories that also appear in `resources/list`, so it rejects `skill://pdf-processing/scripts`. Directory resources need not be listed there and remain addressable either way. Declaring `directoryRead` means that the server MUST support the method for every directory within the skill namespaces it serves as individual files.

**Optional: the scheme check can go.** The handler refuses anything outside `skill://`. That is allowed, but the method is not skill-specific, and a server MAY support it on any directory resource it serves, under any scheme.